An operations lead at a logistics firm wants the dispatchers to chat with the company's AI agents without any of them holding an API key. Before rolling it out, she asks whose account pays.

She is using the TypeScript MCP server in anthropics/claude-quickstarts (`managed-agents/mcp-server-typescript`), which lets Claude Desktop, Claude Code or claude.ai drive Claude Managed Agents as tools. Usage through this server bills to the Anthropic credentials in the server config, not to the chat user's account. The quickstart calls this the point of the design: non-technical users need no keys. It also means the dispatchers' agent runs are charged to those server credentials, so the quickstart advises sizing the workspace limits accordingly. An agent-level session budget is the other lever for controlling spend.